**Q: The model I use in Claude Code thinks by default. Does `MAX_THINKING_TOKENS=0` actually switch that off?**

On the Claude API, yes. Claude Code 2.1.166 (June 6, 2026) made three controls disable thinking on models that think by default: the `MAX_THINKING_TOKENS=0` environment variable, the `--thinking disabled` flag and the per-model thinking toggle. From the command line, either of these does it:

```
MAX_THINKING_TOKENS=0 claude
claude --thinking disabled
```

The condition to watch is how you connect. The change covered models reached via the Claude API, and that release left behavior on third-party providers unchanged, so don't assume the same result if your organization goes through one of those.